**Q: Checking my understanding: flipping `multiSelect` to true is what lets someone tick several answers in an AskUserQuestion prompt, and false keeps it to one?**

Correct. In the AskUserQuestion tool, `multiSelect` is a boolean set on each question: `multiSelect: true` allows the user to select multiple options, and `multiSelect: false` is for a single choice. The plugin-dev command-development skill for Claude Code slash commands shows both. Its authentication question, with options OAuth 2.0, JWT and Session, uses `multiSelect: false`. Its features question allows several picks:

```markdown
**Question 3 - Features to enable:**
- header: "Features"
- question: "Which features do you want to enable?"
- multiSelect: true
- options:
  - Auto-scaling (Automatic resource scaling)
  - Monitoring (Health checks and metrics)
  - CI/CD (Automated deployment pipeline)
  - Backups (Automated database backups)
```

The skill advises against multiSelect for mutually exclusive choices.